Finding out which keywords competitors rank on and bid on is one task a Claude user can hand to a marketplace plugin, along with checking Google Trends and viewing live search results. The listing credits these capabilities, offered on top of standard keyword metrics, to Markifact's Keyword Research MCP, which powers Keyword Research by Markifact.